# Worked example: following one customer through a Linked billing setup

A team is building Linked billing, the beta feature of Claude Platform OAuth apps that bills Claude API requests to a customer's organization.

**Credentials.** The team's federation rule has a blank audience, so the JWT used for federation to the Claude API must be addressed to `https://api.anthropic.com`. The client assertion, the JWT sent to `auth.claude.com`, needs exactly one audience, and the app's **Client authentication** tab lists it as **Expected audience**. As is usual with a blank rule, the two don't match. The team obtains two JWTs from its identity provider, points `ANTHROPIC_IDENTITY_TOKEN_FILE` at the federation one for the SDK and CLI, and points `CLIENT_ASSERTION_FILE` at the other.

**A lost response.** The app requests only the `billing:attribution` scope. A customer approves, but the exchange of the authorization code times out, and the retry returns `invalid_grant`. An engineer checks whether the customer is linked. Had the answer been no, the flow would restart from the pushed authorization request that begins an approval.

**Recovery.** The customer is linked, yet the back end has neither the connection ID nor the OAuth tokens. Because the scope was `billing:attribution` alone, the team sends the customer through approval once more with that same scope. This exchange returns the original connection ID together with a new access token. An app that had also requested `offline_access` couldn't recover this way: it would unlink the customer and have them link again.

**The confirmation screen.** The product now shows "Linked" and makes no claim that billing is active. Linking can finish before Anthropic can bill the organization, such as when its billing isn't set up yet.